# Timeline of a virtual camera session in the Zoom Video SDK for Windows

This sequence comes from the Send Raw Video example in the Windows Video SDK skill of the partner-built Zoom plugin (anthropics/knowledge-work-plugins).

**1. Registration.** The application obtains an `IZoomVideoSDKVideoHelper*` from `sdk->getVideoHelper()` and gives up if it is null. It then constructs a `VideoSource`, the example's implementation of `IZoomVideoSDKVideoSource`, hands it over with `videoHelper->setExternalVideoSource(videoSource)`, and tests the returned code against `ZoomVideoSDKErrors_Success`. After a success it calls `videoHelper->startVideo()`.

**2. Sending.** Each frame goes out through `sendVideoFrame`, a method of `IZoomVideoSDKVideoSender` that reports its outcome as `ZoomVideoSDKErrors`. The example documents its seven parameters this way:

```cpp
ZoomVideoSDKErrors sendVideoFrame(
    char* frameBuffer,     // Y plane or full frame
    char* uBuffer,         // U plane (can be nullptr for NV12)
    char* vBuffer,         // V plane (can be nullptr for NV12)
    int width,             // Frame width
    int height,            // Frame height
    int frameLength,       // Y plane size (width * height)
    int rotation           // 0, 90, 180, 270
);
```

Y is the brightness plane, and U and V are the color planes. With frames in the NV12 format, the two color pointers may be passed as `nullptr`. The value of `frameLength` is width × height, the size of the Y plane, and `rotation` accepts four values: 0, 90, 180 and 270.

**3. Keeping pace.** If the frame rate is too low during sending, the example's explanation is that frame generation is slower than the frame rate. Either optimizing the generation step or lowering the resolution is its suggested fix.

**4. Shutdown.** The function `StopVirtualCamera()` ends the stream. It retrieves the helper through `sdk->getVideoHelper()` and, provided the pointer is not null, calls `videoHelper->stopVideo()`.